Officers need authority to carry out what a board approves, and steps they have already taken may need the board's approval after the fact. Two standard clauses in a written consent address these points, one granting general officer authority and one ratifying prior acts:

```
RESOLVED FURTHER, that the officers of the Company are, and each of them
hereby is, authorized and directed, in the name and on behalf of the Company,
to take all actions and to execute and deliver all documents, instruments,
certificates and agreements as such officers may deem necessary or appropriate
to carry out the intent and purposes of the foregoing resolutions; and

RESOLVED FURTHER, that any actions previously taken by any officer of the
Company in connection with the foregoing are hereby ratified, confirmed and
approved in all respects.
```

Both appear in the unanimous written consent template of the corporate-legal `/written-consent` skill in Anthropic's claude-for-legal repository.